Reusing the existing infrastructure definition is the thing to avoid when a team connects another bucket for Claude safety data in the same AWS account. Multiple buckets per account are allowed, yet the new one can't share the first bucket's CloudFormation stack or Terraform folder; it needs a separate one. The requirement comes from the customer-owned storage setup of Enterprise Frontier Safeguards (EFS), which is in beta.